**Keeping an agent from skipping steps in an Agent Skill workflow**

Workflows with several stages carry a risk that a stage gets left out, which matters most when later steps depend on earlier ones or when a validation gate stands in the sequence. A skill author who wants the agent to know where it stands and to cover each stage can spell the stages out explicitly. The Agent Skills pattern for this is the multi-step workflow checklist, one of several optional techniques to adopt when it fits the task.